Anthropic needs a way to verify the server certificate of `mcp-proxy`, the proxy in a Claude Enterprise MCP (Model Context Protocol) tunnel. That takes a certificate, a certificate authority (CA) to sign it, and the addition of that CA to the tunnel, which is done with a setup token. The certificate also needs renewal, handled by scheduled runs. In a typical install, all of this is the job of the component named `setup`.